An operations manager likes that a new ticket-sorting skill gets more answers right, but she suspects it is slower and heavier to run. She also wonders whether one unusually long run distorted the averages.

Step 4 of benchmark analysis in the skill-creator plugin's analyzer agent covers this. The analyzer examines three measurements from the benchmark runs: `time_seconds`, `tokens` and `tool_calls`. With them it asks whether the skill significantly increases execution time, whether resource usage shows high variance, and whether outlier runs skew the aggregates.

The results come back as plain-text notes. Two of the analyzer's examples show the form: "Skill adds 13s average execution time but improves pass rate by 50%" and "Token usage is 80% higher with skill, primarily due to script output parsing". Those figures are illustrations, not measurements of a particular skill.